Rosa leads a logistics team and was just told she is now responsible for setting up Claude in the #dispatch Slack channel. She has been hunting through Slack's menus for a settings screen, and she hasn't actually joined #dispatch yet.

Rosa has been named a channel manager in Claude Tag. On the Enterprise plan, a channel manager is a member of the Claude organization who sets up Claude in specific channels without holding the Owner role. Her first step is to join #dispatch, because a channel manager has to be a member of the channel in Slack.

Her workspace for the job is the channel's Configure page. It opens on claude.ai rather than inside Slack: she selects the **Configure** link in any Claude reply in the channel. The page is split into tabs, including **General** and **Tools and access**.